Suppose a Java service built on the Claude API already uses web search and the memory tool, and its team now wants task budgets. Web search and memory are non-beta, as are tool search, strict tool use, programmatic tool calling, generated files, cache diagnostics, Agent Skills and user profiles, all of which belong with `client.messages()`. Task budgets are in the beta group together with context editing and the MCP connector. A request that uses any of those three is sent with `client.beta().messages()` and built from the types in `com.anthropic.models.beta.messages`.